**The more-than-20-images limit in browser use**

The stricter per-image size limit takes effect once a request with the browser use tool (`browser_toolset_20260801`) holds more than 20 images. Screenshots and `zoom` images from earlier results count toward that total. The Claude API doesn't downscale toolset images, so your executor, the code that runs the browser, resizes them before returning them. An image over this limit or over the model's image size limits causes `invalid_request_error`.